**Deployment `budget` versus session `budget`**

A deployment's `budget` in the Claude Managed Agents beta is copied onto each session that the deployment fires, giving every one of them that hard cap on list-priced spend. The `amount` is in cents (`"2500"` is $25.00). Its editing rules are looser than a session's. A session budget is create-only and can never be added by update, while a deployment budget can be added where none exists and added again after it has been cleared.

```json
"budget": {
  "type": "limit",
  "max_list_cost": { "amount": "2500", "currency": "USD" }
}
```